**Q: I've inherited a Claude API service and was told to "fix caching." What do I check first: breakpoints?**

Breakpoints come second. A `cache_control` marker only says where a cacheable prefix ends, and it can't help when the bytes before it keep changing. Three design decisions matter more, so settle them first:

1. **Frozen system prompt.** No date, mode or user name is interpolated into it; dynamic context goes later in `messages`.
2. **Fixed tools and model.** Neither changes during a conversation, since tools render at position 0 and caches are scoped to a model.
3. **Forks that reuse the parent's prefix.** Summarization, compaction and sub-agent calls copy `system`, `tools` and `model` verbatim and append their own content at the end.

Once those hold, tune where the markers go.